Agentic coding represents a fundamental shift in how software is built, Anthropic argues in its guide "Scaling agentic coding across your organization." The shift it describes runs from human-written to human-guided development. The guide, which reflects insights as of August 2025, also calls agentic coding a team's "cognitive multiplier."